**Max size of a Claude Desktop 3P export? What happens above it?**

An export, the zip file that moves your Claude Desktop on third-party (3P) data to a new device, holds up to 20 GB of data and 5,000,000 files. Past either limit, it drops whole groups of files rather than single ones: all of a project's files, all of a session's attached files, or all of a session's output files. It starts with whichever group is largest in total. An export past either limit can also leave out a whole design or slide deck, and the export's last screen lists it. Versions before 6.6395.0 apply a stricter rule and leave out any of the three groups that totals more than 100 MB.